**Q: I just set `disableRemotePreviewScripts` to `true` in our managed settings. What should I tell people who use SSH and WSL sessions in Claude Desktop's Code tab?**

Ask them to restart Desktop so that the setting applies, then describe these changes:

- In the Browser pane (v5.1231.0 or later), previews don't run scripts, so script-drawn charts and tables stay empty.
- In the file pane (v7.37095.0 or later), an HTML file shows as code with `HTML preview isn’t available here, so this file is shown as code.`
- If Desktop picks up the setting before the restart, Browser pane previews that are running scripts close with a message that starts `This preview closed because scripts are turned off for previews.`

Exported files still run their scripts in a browser.